Sofia maintains a pipeline that drafts technical articles with the Claude API. Each morning she deletes stray emojis, awkward phrases and remarks about being an AI by hand, and she wants that cleanup automated.

A chaining workflow handles it: the first request produces the article, and a second request passes that article back to Claude with specific revision steps. A prompt for the second request can read:

```
Revise the article provided below. Follow these steps to rewrite the article: 1. Identify any location where the text identifies the author as an AI and remove them 2. Find and remove all emojis 3. Locate any cringey writing and replace it with text that would be written by a technical writer
```

Sofia places the drafted article below these instructions, so Claude has the full text to rewrite.